# Decision guide: stream a long Claude API request or wait for it?

This guide covers long-running Messages API calls made with the Anthropic Python SDK. A non-streaming call waits for the complete response, while a streaming call receives data as it is sent.

**Is `max_tokens` large, or will the request run long?** Consider the streaming Messages API. A large `max_tokens` value is best avoided without streaming, because some networks cut connections that sit idle for a while. The request can then fail or time out with no response from Anthropic.

**Could a non-streaming call exceed about 10 minutes?** The SDK raises a `ValueError` when it expects that. Two choices switch the error off:

| Choice | How |
| --- | --- |
| Stream the response | Pass `stream=True` |
| Override the timeout | Set `timeout` on the client or on the request |

**If you override the timeout, is it long enough?** A non-streaming request whose latency outlasts its timeout is ended by the client, which drops the connection and retries without getting a response.

**If you stream, might there be long gaps in the data?** A started stream fails after 5 minutes of silence by default. Give `with_options()` a `timeout` for that request, or `None` to remove the limit:

```python
from anthropic import Anthropic

client = Anthropic()

stream = client.with_options(timeout=None).messages.create(
    max_tokens=1024,
    messages=[{"role": "user", "content": "Write a long report."}],
    model="claude-opus-5-6",
    stream=True,
)
```

Setting `timeout` on the client would change the non-streaming limit as well.

**Does the SDK do anything about idle connections?** It enables a TCP socket keep-alive option, which lessens the effect of idle timeouts on some networks. Supplying a custom `http_client` to the client can override that option.